**`domain_limit_exceeded` in the Claude Tag organization API (beta)**

`domain_limit_exceeded` is an HTTP 400 error code in Anthropic's beta Claude Tag organization API. It means that the Bundle holds as many Bundle Domains as it can. Bundle Domains are held by a Bundle and have identifiers starting with `apr_`. Only a create request returns this error. The `details` value is a `BetaDomainLimitExceededErrorDetails` object, which repeats the code in its `error_code` field.

```
details: BetaDomainLimitExceededErrorDetails
  error_code: "domain_limit_exceeded"
```